**Why a SaaS review picks its battles**

Large SaaS vendors in particular are reluctant to change their standard contracts, about as reluctant as airlines are to change ticket terms. That comparison is the reasoning given for having Claude choose which points to contest according to the legal team's own playbook, the positions recorded in its CLAUDE.md practice profile. The claim and the instruction both come from saas-msa-review, the SaaS agreement review skill in the commercial-legal plugin of claude-for-legal, Anthropic's GitHub repository.